A podcast platform started swapping the certificate authority (CA) on its Claude Enterprise MCP tunnel, and the swap failed halfway. The engineer printed each install's fingerprint and plans to revoke whatever didn't appear.

That list may be incomplete, because a proxy can use an old CA that the command doesn't print. Add the old fingerprint from your records in either case:

- A replacement failed or is unfinished, or a CA was lost, and some proxy, including one on an added host, might still serve the old server certificate.
- An install that has ever connected prints nothing, or prints a fingerprint an Owner can't find under **Certificates**.

Without such a record, revoke nothing and contact the Anthropic account team. Research preview tunnels need release 3.0.0 or later.